Diego's team runs a hosted server that does more than return text to Claude: it shows users an interactive seating chart for event planning. He assumes that something with its own interface needs a special submission channel, and he goes looking for one.

No separate channel is needed. What his team built is an MCP App, which is a remote MCP server that surfaces interactive UI, and Claude's Connectors Directory takes MCP Apps the same way as other remote servers. Diego opens the developer portal at claude.ai/directory/manage, selects **Submit new** and chooses **MCP connector**.

The one addition for an MCP App is a set of carousel screenshots for the directory listing. He should prepare 3–5 PNG images, each at least 1000px wide, alongside the materials that every connector needs: a documentation URL, a privacy policy URL, a support contact and an icon.